Owen repairs bicycles and heard from another shop owner that Claude can handle bills and reorders. He has a Claude Pro plan but cannot find where to switch this on.

What he needs is the Small Business plugin, available on Pro, Max, Ultra, Team and Enterprise plans. He can add it in Claude on the web or in the Claude desktop app with these steps:

1. Open Claude, select Customize in the left sidebar, and choose Plugins.
2. Open Discover.
3. Select Small Business, then Add.
4. Connect his tools when Claude asks.

Once the plugin is added, all of its skills are available to him. A skill is a set of instructions for one specific task, such as sorting bills or planning a reorder.